Reviewing a colleague's worker for a furniture retailer's order-audit agent, a developer finds an `if` statement that inspects the kind of every queued job before running it, in case something other than an agent session turns up.

That guard can be deleted. In a Claude Managed Agents self-hosted sandbox, your worker claims items from Anthropic's work queue and runs their tools locally, and `handle_item` already ignores and force-stops any work item that is not a session. A drain loop, which empties the queue after a `session.status_run_started` webhook, therefore needs no `work.data.type` check. In the Python SDK, every item goes straight through:

```python
async for work in client.beta.environments.work.poller(
    environment_id=environment_id,
    environment_key=environment_key,
    block_ms=None,
    reclaim_older_than_ms=2000,
    drain=True,
    auto_stop=False,
):
    await client.beta.environments.work.worker(workdir="/workspace").handle_item(
        work_id=work.id,
        environment_id=environment_id,
        session_id=work.data.id,
        environment_key=environment_key,
        work_secret=work.secret,
    )
```